Which model ID format should a forked commerce agent use, and where in the project is its platform chosen? For the open-source Claude for commerce blueprint, the answer is given per runtime path. The Messages API and Claude Agent SDK paths can point at the Claude API, Amazon Bedrock, Claude Models on Google Cloud (Google managed), Microsoft Foundry, or your own gateway, while the Claude Managed Agents path uses the Claude API. Platform selection and expected model ID format for every path are laid out in the repository's deployment guide.